`STATUS_MEDIA_TYPE_AUDIO_NOT_SUPPORT` is Zoom RTMS status code 9, meaning that the audio stream is not supported. It opens a run of five such codes in `RTMS_STATUS_CODE`, followed by 10 `STATUS_MEDIA_TYPE_VIDEO_NOT_SUPPORT`, 11 `STATUS_MEDIA_TYPE_DESKSHARE_NOT_SUPPORT` for screen share, 12 `STATUS_MEDIA_TYPE_TRANSCRIPT_NOT_SUPPORT` and 13 `STATUS_MEDIA_TYPE_CHAT_NOT_SUPPORT`. Code 14, `STATUS_MEDIA_TYPE_INVALID_VALUE`, means an invalid media type value. The partner-built Zoom plugin for Claude lists them in its RTMS data-types reference.